**Includes and namespace for a Zoom raw video renderer delegate on Windows?**

A renderer delegate is the class that receives video frames from the Zoom Windows Meeting SDK. In the raw video capture guide of the partner-built Zoom plugin, found in Anthropic's knowledge-work-plugins repository, its header file `ZoomSDKRendererDelegate.h` begins like this:

```cpp
#pragma once
#include <windows.h>
#include <cstdint>
#include <rawdata/rawdata_renderer_interface.h>
#include <zoom_sdk_raw_data_def.h>
#include <fstream>
#include <iostream>

using namespace ZOOM_SDK_NAMESPACE;
```

Two of those includes belong to the Zoom SDK: `<rawdata/rawdata_renderer_interface.h>` and `<zoom_sdk_raw_data_def.h>`. `<windows.h>` is listed ahead of them, and the remaining three are standard C++ headers. The namespace the header brings into scope is `ZOOM_SDK_NAMESPACE`.